General ledger reconciler is a pre-built agent reference architecture from Anthropic for financial services firms, grouped under finance and operations. It reconciles general ledger accounts and runs net asset value calculations against the books of record. As one of ten such templates for Claude, it packages the skills, tools, and data connections the workflow needs, and firms can fit it to their own data sources and review steps.